**How to Handle a Received Demand Letter with the litigation-legal Plugin**

These steps apply to the litigation-legal plugin (Litigation Counsel Plugin) in Anthropic's anthropics/claude-for-legal repository, which keeps incoming legal correspondence in a folder called `inbound/`.

**1. Know the folder name.** Each item's folder under `inbound/` is named with a slug in the pattern `[type]-[sender-short]-[yyyy-mm]`. For a demand letter received, the illustrative example in the folder's README uses the prefix `demand-rec`:

```
demand-rec-acme-2026-04
```

The other example prefixes are `subpoena` for a third-party subpoena, `regulator` for a regulator inquiry, and `preservation` for a preservation letter received.

**2. Run the triage command.** Pass it the path to the letter:

```
/litigation-legal:demand-received [path]
```

The command produces a `triage.md` analysis and, optionally, a draft response.

**3. Review the related-matter check.** During triage, the plugin cross-checks the matter log, `matters/_log.yaml`, for matters with the same counterparty or an overlapping subject. When it finds one, the triage flags it and offers to add the letter as a related_matter entry.

**4. Route a counter-demand to the outbound side.** Sometimes the answer to an inbound demand is itself a demand. In that case the triage hands off to `/demand-intake`, already pre-populated. The resulting outbound demand is stored in `demand-letters/`, the plugin's folder for outbound demands, and it carries a cross-link back to the inbound folder holding the letter that prompted it.

**5. Have a lawyer review the result.** The plugin treats every output as a draft for attorney review, and it gates consequential actions such as sending behind explicit confirmation.